Two days into her job as IT administrator at a logistics firm, Fatima inherits the company's automation system from a colleague who has left. She wants to see how the work is organised and which saved logins exist, and she would rather ask questions than click through every screen.

The system is an n8n instance, and the n8n plugin for Claude lets her talk to it directly from Claude. Three of the plugin's tools address her questions. `search_projects` searches projects and `search_folders` searches folders, which together cover how things are arranged. `list_credentials` lists credentials. The plugin's listing in the Claude marketplace, at claude.com/marketplace/plugins/n8n, names projects among the resources that a user can search and manage, along with workflows and data tables, and it shows all three tools in its tool list.